Capturing what Claude replied in Excel, PowerPoint, Word, or Outlook requires an OpenTelemetry collector delivered by an administrator-managed settings document, with the Claude's responses content category selected. Claude for M365 then writes the reply to the `response` attribute on every model call's span. Each completed call with text in its reply also yields a separate log record holding `event.name`, `response`, `response_chars`, `model`, `request_id`, and the call's surface, session, member, and organization attributes. That record is named `office_agent.assistant_response`.